**Briefing: MakeBox Telegram Bot MCP**

MakeBox Telegram Bot MCP is a plugin listed in the Claude marketplace. Its developer is MakeBox AI, and its listing states its purpose in one line: "Connect Telegram bots to Claude for safe drafting and publishing." The starting point for a new user is tg.makebox.ai, where the user sets up a bot and a plan.

*Developer tier.* The marketplace page for the plugin shows a developer tier, and for this plugin the tier is Verified. Verified plugins come from developers whose identity Anthropic has verified. The label therefore refers to the identity of the developer, which in this case is MakeBox AI.

*Contents.* Three components are included with the plugin:

1. Makebox Telegram, which connects to tg.makebox.ai.
2. telegram-bot-publishing, which covers setting up and managing a Telegram bot through MakeBox.
3. telegram-publishing-specialist, which assists with authorized Telegram bot content.

The address tg.makebox.ai appears in two roles. It is where a person goes first to set up the bot and plan, and it is also the address that the Makebox Telegram component connects to.

*Getting it.* The marketplace page for MakeBox Telegram Bot MCP carries an "Add to Claude" link, which opens in a new tab.